A dean faces a respected professor who is convinced that giving students AI will ruin education, and he wants to know whether such opponents ever change their minds. Jeff Rubin, who led the rollout of Claude at Syracuse University, told of one who did. One of the biggest detractors of the effort, someone genuinely worried that it would ruin education, had recently sent a note saying she was excited about the future. Rubin offered his own explanation for the shift. He thought it happened because she was heard, and because she realized the effort was as much about educating her as about educating the students. He told this story right after describing Syracuse's Communities of Practice, open forums where any faculty or staff member can raise concerns about AI.